**Webhook response timing in Zoom RTMS**

Webhook response timing is one of the most common problems in Zoom Realtime Media Streams (RTMS), according to the zoom-rtms skill in the partner-built Zoom Plugin. The skill says that the handler receiving an RTMS webhook must respond with 200 immediately, before any processing takes place. If the response is delayed, Zoom retries the webhook, and the retry leads to duplicate connections. "Respond 200 immediately" is the first item in the skill's list of critical gotchas.